**When do I really have to back async tools out of a conversation, wait tool included?**

Two Messages API 400 errors have that fix. `not available for HIPAA-configured organizations` means the organization has HIPAA readiness enabled, and async tools aren't available to it. `does not support async tools` means the request's model lacks support; there you can instead move to a model that has it.

To back out, end each running call, give every async call one final result in place of its first, delete the late results, and remove the wait tool from `tools`, plus any `tool_addition` or `tool_removal` block that refers to it. Removing the wait tool invalidates the prompt cache from the start, and with thinking blocks the edits can fail the prefix check.